A new hire at a virtual-events company has been told to check callback signatures against the Zoom SDK's own declarations, but she cannot tell which of the many header files to open.

For Custom UI mode (`ENABLE_CUSTOMIZED_UI_FLAG`) of the Zoom Windows Meeting SDK, the partner-built Zoom plugin's Virtual Method Implementation Guide (anthropics/knowledge-work-plugins, written for SDK v6.7.2.26830) points to one folder, `SDK/x64/h/customized_ui/`. Each event interface has its own header there.

`ICustomizedUIMgrEvent` is declared in `customized_ui_mgr.h`, and `ICustomizedVideoContainerEvent` in `customized_video_container.h`. For shared content, `ICustomizedShareRenderEvent` lives in `customized_share_render.h`. The fourth, `ICustomizedImmersiveContainerEvent`, is in `customized_immersive_container.h`.

Once the right file is open, she looks for methods marked `= 0`. Those are the pure virtual methods that her listener class must implement, and the guide advises copying their signatures exactly.